`CallToolResult` is the result a server returns for a `tools/call` request (a tool invocation) in Model Context Protocol (MCP) version 2026-07-28. It requires `resultType`, a string, and `content`, an array of `ContentBlock` objects that represent the unstructured result of the call. The fields `_meta` (a `ResultMetaObject`), `structuredContent` and `isError` are optional, and further string keys are permitted.

```ts
interface CallToolResult {
  _meta?: ResultMetaObject;
  resultType: string;
  content: ContentBlock[];
  structuredContent?: unknown;
  isError?: boolean;
  [key: string]: unknown;
}
```